# How to handle `server/discover` in an MCP client

These steps are for authors of Model Context Protocol (MCP) clients on specification version 2026-07-28.

**1. Decide whether to call it.** The `server/discover` request asks a server to advertise its supported protocol versions, its capabilities and other metadata. Calling it is optional for a client, since version negotiation can also take place inline through per-request `_meta`. Servers have no such choice and MUST implement the method.

**2. Model the result.** The server returns a `DiscoverResult` with this shape, written as a TypeScript interface:

```ts
interface DiscoverResult {
  _meta?: ResultMetaObject;
  resultType: string;
  supportedVersions: string[];
  capabilities: ServerCapabilities;
  instructions?: string;
  ttlMs: number;
  cacheScope: "public" | "private";
  [key: string]: unknown;
}
```

Five fields are required and two, `_meta` and `instructions`, are optional. The index signature on the last line means additional keys are allowed, so their presence is not an error.

**3. Check `resultType` before parsing.** This string identifies the type of the result, which lets the client work out how to parse the object. Servers implementing 2026-07-28 MUST include it. Servers on earlier protocol versions do not send it, and for their results the client MUST treat the missing field as `"complete"`.

**4. Pass on `instructions` when present.** The field holds natural-language guidance describing the server and its features. A client can use it to give an LLM a better understanding of the available tools, and including it in a system prompt is one way to do so. Server authors should focus this text on what helps the model use the server effectively, and it should not repeat what the tool descriptions already say.